**Optional tracking numbers in a shipping tool**

A logistics dashboard borrows its shipment schema from an OpenAPI file, where the tracking number and status are marked `nullable` because new orders have neither. Sent to Claude Sonnet 5.6, the request returns a 400.

With structured outputs, the Claude API feature that holds output to a JSON schema, Claude Opus 5.6 and Claude Sonnet 5.6 reject keywords outside JSON Schema, and `nullable` is one. A plain string field expresses the same idea as `"type": ["string", "null"]`. A field that uses `enum`, `const` or `allOf` takes `anyOf` with `{"type": "null"}` instead. The shipment needs both forms:

```json
{
  "type": "object",
  "properties": {
    "tracking_number": {"type": ["string", "null"]},
    "status": {
      "anyOf": [
        {"type": "string", "enum": ["packed", "shipped"]},
        {"type": "null"}
      ]
    }
  },
  "additionalProperties": false
}
```